"Where did this revenue number come from?" a deal partner asks, pointing at a cell. The analyst who copied it from a thick offering memorandum last week cannot remember the page.

The datapack-builder skill, part of the Investment Banking plugin in Anthropic's financial-services GitHub repository, builds the answer into Step 1.2 of its workflow, "Extract financial statements". It tells Claude to locate historical income statement data, extract balance sheet snapshots (year-end or quarter-end), find the cash flow statement, and extract management projections if available. The step also says to note all page references for traceability. This supports one of the skill's data accuracy standards for its Excel workbooks, which is to trace every number to its source document with a page reference. Recording pages during extraction means the partner's question can be answered by turning to the cited page.